**CI job that messages an agent and reads its events**

*Which `ant` CLI command fits an unattended pipeline step for Claude Managed Agents? I planned to pipe text into `ant beta:sessions connect` and capture what comes back.*

Choose a different pair of commands for that. Unless you add `--web`, which opens a session viewer in a browser, `ant beta:sessions connect` needs an interactive terminal. For scripts, the CLI offers two commands that split the work between reading and writing:

- `ant beta:sessions:events stream` streams the session's events.
- `ant beta:sessions:events send` sends events to the session.

Build your pipeline step on those two. Keep `connect` for the times when a person at a terminal wants to follow the transcript and step in.